A reviewer on a wedding-planning app's pull request asks why its calls to Claude never say which workspace they belong to, when another service at the company always does. The author wonders whether a line was forgotten.

Nothing is missing if the app's Developer API key is scoped to one workspace. Such a key works only in that workspace, so Claude API requests made with it can leave out the `anthropic-workspace-id` header.

Sending the header is allowed, with one restriction: its value must be the ID of the key's own workspace. Naming a different workspace doesn't widen the key's reach, and the API answers with a 404 `not_found_error`. The rule differs for keys scoped to the organization, which work in several workspaces and need the header on each Claude API request.